**Anthropic Ruby SDK 1.68.0: Admin API and user profile additions**

Version 1.68.0 of the Anthropic Ruby SDK, released on 2026-09-01, extended organization administration and user profiles. It added support for organization compliance settings in the Admin API, and it brought pagination to the endpoints that list organization rate limits. User profiles gained a field named `external_user_onboarded_at`. The user profile list also became sortable by name through `order_by=name`.